**Q: What does recording a demonstration for Claude actually gain me, and is it browser-only?**

Anthropic names two benefits for the pattern, in which a person records a task and the recording is fed back to Claude as context (called "Teach Mode" in Claude in Chrome). First, it improves reliability on workflows Claude can mostly handle but occasionally gets wrong. Second, it unlocks entirely new workflows that Claude can't complete from a text prompt alone.

It isn't limited to browsers. Anthropic says the core idea is straightforward to implement and adapts well to both browser and desktop environments. These claims come from its May 13, 2026 guide, whose recommendations cover the Claude 4.6 family (Opus 4.6, Sonnet 4.6, Haiku 4.5) and Opus 4.7.